**`last_id` in the Claude API List Models response**

`last_id` is a top-level field of the response from the Claude API's List Models endpoint, `GET /v1/models`. Its value, a string or null, is the ID of the final item in the `data` list. It works as a forward cursor: sent as the `after_id` query parameter, it returns the page of results immediately after that model. In this request, `$LAST_ID` holds the `last_id` from the prior response:

```bash
curl "https://api.anthropic.com/v1/models?after_id=$LAST_ID" \
    -H 'anthropic-version: 2026-10-21' \
    -H "Authorization: Bearer $ANTHROPIC_API_KEY"
```